Before a connector developer creates an account for someone who signs up with their Claude account, that person has to be shown the developer's privacy policy and terms. The developer also has obligations about when to delete Sign-In Data, for example the person's name and email address. Both rules for the signing in with Claude beta come from the same place: Section 2 of the Linked Identity Terms, published at https://www.anthropic.com/legal/linked-identity-terms.